**`agent: agent.id` needs an agent behind it (Ruby, Claude Managed Agents)**

`agent: agent.id` is the shortest way to tell `client.beta.sessions.create` which agent a Claude Managed Agents session runs. The ID belongs to an agent that `client.beta.agents.create()` has already made, because a session cannot start without an existing agent. The Ruby SDK also accepts the same reference as a typed hash that includes the version: `agent: {type: "agent", id: agent.id, version: agent.version}`.

```ruby
# agent: returned earlier by client.beta.agents.create
# environment: returned earlier by client.beta.environments.create
session = client.beta.sessions.create(
  agent: agent.id,
  environment_id: environment.id
)
```